**Quick answers from Claude for single-topic features**

A help box on a travel company's baggage page gets questions about baggage, such as "Can I bring a second carry-on?" One search can find the articles for questions like that, so the app can retrieve them itself and get Claude's answer with just one request to the Claude API. That keeps the wait short. A question that spans several topics may need articles the lone search didn't find. This way of retrieving documents before calling Claude is known as searching first.